After a push, Claude's managed Code Review service sometimes reuses an earlier review's result for a GitHub pull request. When none of that review's Important findings, the bugs that should be fixed before merging, remain open, a new review isn't needed. You can recognize this situation by the title on the **Claude Code Review** check run: **Code review skipped — no new changes**.